Adding citations to a research brief after it has been written is painful, which is why Anthropic's Claude Cowork product guide says to request them in the first prompt. A topic alone is also not enough direction: the same guide recommends naming the reader and the decision the brief is meant to support. Both tips apply when Claude Cowork is asked to synthesize a folder of collected research into a written brief.